**Worked example: one turn of the computer toolset, call by call**

Suppose an application uses Claude Opus 5.6 through the Claude API to fill in a form in a desktop program. It offers computer use, the tool that lets Claude work a desktop, through the computer toolset. The toolset is generally available and needs no beta header. The whole declaration is one entry, with no `name` and no display dimensions:

```json
"tools": [{"type": "computer_toolset_20260801"}]
```

A toolset is a bundle of member tools, and Claude Opus 5.6 often calls several of them in one turn. Each call is its own `tool_use` block. The block's `name` is the member tool, and the block carries `"toolset_name": "computer"`. Assume that this turn holds four calls:

| Call | `name` | What the result contains |
|---|---|---|
| 1 | `left_click` | `OK` |
| 2 | `type` | `OK` |
| 3 | `screenshot` | an image |
| 4 | `zoom` | an image |

The application performs the four actions and sends four `tool_result` blocks, one for each call, in the next `user` message. Every one of them repeats `"toolset_name": "computer"`, including the two that say only `OK`. Images are needed for `screenshot` and `zoom` alone.

Now suppose the following turn opens with another `left_click`. Its coordinates refer to the pixels of the full screenshot returned in call 3. The zoom in call 4 does not change that frame of reference. The application also has to make sure that the screenshot in call 3 already fits the model's image limits when it is returned.